**With Claude Cowork, do I have to sit there responding the whole time as I do in Chat? And do I still end up copying text out at the end?**

Neither applies. In Claude Chat you are present for every turn, and the output is text that you read, copy or take elsewhere. Claude Cowork changes both your role and the result. You describe the job once and check back, and what you get is a finished file or an action taken. Asking about a report in Chat leaves you with text in the conversation, whereas delegating the report to Cowork leaves you with the document itself to review.